**Building the Voyage AI embeddings call in an API testing tool. Which headers and body fields do I fill in?**

The embeddings endpoint of the Atlas Embedding and Reranking API takes two headers. `Authorization: Bearer $VOYAGE_API_KEY` carries your MongoDB Atlas model API key as a bearer token, and `Content-Type: application/json` declares the body format. The JSON body names the text in `input`, the embedding model in `model`, and the text's role in `input_type`. As a `curl` command to copy values from:

```bash
curl https://ai.mongodb.com/v1/embeddings \
  -H "Content-Type: application/json" \
  -H "Authorization: Bearer $VOYAGE_API_KEY" \
  -d '{
    "input": ["Sample text 1", "Sample text 2"],
    "model": "voyage-4",
    "input_type": "document"
  }'
```

In this request `input` is an array of strings. A key scoped to a geography goes to that geography's endpoint in place of `ai.mongodb.com`.